**Keeping model cost under control in a Claude Code workflow**

*Hi! I flip between models a lot, and I'm about to start a big dynamic workflow. Does every stage really need the strongest model? How do I manage that?*

You have two levers. First, if you habitually drop to a smaller model for routine work, look at `/model` before launching a large run. Workflow agents run on your session's model when nothing else assigns them one, so confirm it's the model you intend.

Second, say so when you describe the task: ask Claude to put a smaller model on the stages that don't need the strongest one. Claude writes the workflow script, and a script can name a model for a stage, so the request belongs in your task description.